**A repository can disable Remote Control auto-connect but not enable it**

If a repository's `.claude/settings.json` or `.claude/settings.local.json` asks Claude Code to connect Remote Control automatically at session start, the request has no effect, because a `true` from those two files is disregarded. A `false` there does work and switches auto-connect off for that checkout. Besides the four settings files, a leftover value written to `~/.claude.json` by an older version is still read. This one-way rule belongs to the setting `remoteControlAtStartup`.